A manufacturing firm runs Sentry on its own servers under an internal hostname. Its systems administrator, Rafael, is setting up Claude to read errors for the team, and he notices that the form in front of him already lists a web address that isn't where their Sentry lives.

He is looking at the connect form for Claude Tag's Sentry connector, which has two fields to get right:

| Field | Value |
| :- | :- |
| Claude's auth token | The API key from Sentry |
| Allowed websites | `sentry.io` (preset) |

The preset is `sentry.io`, but self-hosted Sentry uses your own hostname instead. Rafael should put the firm's Sentry hostname in **Allowed websites**. In **Claude's auth token** he pastes the key from Sentry, preferably an internal-integration token rather than a user auth token. Clicking **Connect** saves the connector.